Before answering a Zoom Meeting SDK question, five details should be collected. One is whether the app runs on Web, Android/iOS, Windows/macOS or headless Linux. For web apps, another is whether it uses Client View (CDN and `ZoomMtg`) or Component View (npm and `ZoomMtgEmbedded`). The rest are whether the user joins as a participant or starts as host, which auth inputs are on hand, and the full error code or message plus SDK version. The Zoom plugin for Claude, in the knowledge-work-plugins repository, calls these its fast routing questions.